A cloud engineer whose company uses Claude Platform on AWS copied a colleague's command for switching on organization activity capture. It points at `api.anthropic.com` with a bearer key, while her shell holds AWS credentials.

Claude Platform on AWS has its own form of the beta Update Compliance Settings call. It goes to a regional host and is signed with SigV4:

```bash
curl https://aws-external-anthropic.$AWS_REGION.api.aws/v1/organizations/compliance_settings \
    -H 'Content-Type: application/json' \
    -H 'anthropic-version: 2026-10-21' \
    --aws-sigv4 "aws:amz:$AWS_REGION:aws-external-anthropic" \
    --user "$AWS_ACCESS_KEY_ID:$AWS_SECRET_ACCESS_KEY" \
    -H "x-amz-security-token: $AWS_SESSION_TOKEN" \
    -H "anthropic-workspace-id: $ANTHROPIC_AWS_WORKSPACE_ID" \
    -d '{
          "state": {
            "type": "enabled"
          }
        }'
```

The access key and secret go to `--user`, the session token goes in `x-amz-security-token`, and the workspace ID goes in `anthropic-workspace-id`. The path and body stay the same, and `enabled` turns on the Compliance API and begins capturing organization activity events.